The algorithmic-art skill, part of Anthropic's anthropics/skills repository on GitHub, gives Claude three suggestions for an algorithmic philosophy about controlled chaos. An algorithmic philosophy is the aesthetic manifesto Claude writes before coding a generative piece in p5.js. When its theme is controlled chaos, the skill says to consider using random variation within strict boundaries, bifurcation and phase transitions, and order emerging from disorder.